**We haven't picked who will run our new organization in Claude for Government. Do I have to wait to create it, or can I skip the owner field?**

Go ahead and skip it. **Primary Owner email (optional)** in the **Add organization** section can be left blank. In that case you, the tenant administrator, manage the organization yourself.

Later, once people have joined, you can open the organization's **Users** page and make one of them Primary Owner. Note that granting the Primary Owner role as a tenant administrator isn't possible for an organization that manages its own billing account.